On his first week at a logistics company, Kwame learns that the business has a Claude Enterprise plan. A colleague mentions that the Claude app on the team's iPhones is "the one IT manages", and Kwame wants to know how it relates to the app that he uses at home.

The colleague is describing Claude for Intune, which is the managed version of Claude for iOS for Enterprise plans. The distinction matters for updates. With Claude for iOS at home, Kwame can update manually by opening the App Store, tapping the "My Account" button or his photo, scrolling down to pending updates, and tapping "Update". With Claude for Intune, his IT team controls when the app updates, provided that the organization installed it through Intune.